`tasks:write` is the classic Zoom OAuth scope described as "Update or trash tasks". Its two associated APIs are "Create a new task" and "Update task fields". The admin variant, `tasks:write:admin`, has a shorter list containing only "Update task fields". This is how the two scopes appear in `classic-scopes.md`, the reference file in the Zoom plugin of Anthropic's knowledge-work-plugins repository.